**One request produced both a deck and a workbook through Agent Skills. Do I get one bundle back, or how do I fetch them separately?**

You fetch them one by one. Agent Skills on the Claude Messages API (packaged instructions and files such as Anthropic's `pptx` and `xlsx` skills) run through code execution, so the `.pptx` and the `.xlsx` are both written inside the execution container. The response carries a separate file ID for each generated file, so two files means two IDs. Pass each ID to the Files API. In the Python SDK that looks like this:

```python
# file_ids holds the IDs taken from the response
for file_id in file_ids:
    client.files.download(file_id)
```

The HTTP equivalent of that call is `GET /v1/files/{id}/content`, issued once per file.